An events coordinator with no programming background wonders whether someone like him could ever automate long, many-step chores. Austin Lau, growth marketing lead at Anthropic, described a similar starting point in his June 3, 2026 article on Claude Cowork. He first turned to Claude Code, Anthropic's tool made for developers, for long, multi-step tasks that chat wasn't equipped to handle. His work was non-technical, and he used Claude Code only because Claude Cowork didn't exist yet. Within a week, he said, he went from not knowing what a terminal was to building Claude Code workflows that completed 30-minute tasks in 30 seconds. By the time of the article, 90% of his work happened in Claude Cowork. For the coordinator, Lau's account points to Claude Cowork as the place for this kind of work.